Finding names in the pull request review crew (anthropics/claude-quickstarts) carry across later pushes, whether the finding was proven or not. New findings continue from the last number, so B2 stays B2 and the next one is B3. The bug hunting agent is told what is already filed so that it looks for new bugs. A merge into the branch keeps the names. After a force push they stay when an earlier commit that the crew marked is still in the pull request; if every marked commit is rewritten, the names are lost and the crew starts over.